**Q: I want my Claude skill to be mandatory for everyone at our company. If I pick "Required" when submitting it, does that settle it?**

It doesn't. On Team and Enterprise plans, you submit a skill to your organization's library by opening it and clicking "Publish to org." If your organization requires review, you choose how you'd like it offered (Available to install, Installed by default, or Required), optionally add release notes for the reviewer, and submit.

Your selection is a proposal. The reviewer, who is an owner or someone with permission to review requests, sees it preselected and can change it. The reviewer also decides the audience: everyone, or specific groups.